**Decision guide: which exception to catch in the Claude API C#, Ruby and PHP SDKs**

Find the failure you want to handle, then take the class for your language. Ruby names sit under `Anthropic::Errors` and PHP names under `Anthropic\Core\Exceptions`.

- **Invalid request (400):** C# `AnthropicBadRequestException`, Ruby `BadRequestError`, PHP `BadRequestException`.
- **Missing or invalid key (401):** C# `AnthropicUnauthorizedException`, Ruby `AuthenticationError`, PHP `AuthenticationException`.
- **Credential not allowed (403):** C# `AnthropicForbiddenException`, Ruby `PermissionDeniedError`, PHP `PermissionDeniedException`.
- **Not found (404):** C# `AnthropicNotFoundException`, Ruby `NotFoundError`, PHP `NotFoundException`.
- **Status 422:** C# `AnthropicUnprocessableEntityException`, Ruby `UnprocessableEntityError`, PHP `UnprocessableEntityException`.
- **Rate limited (429):** C# `AnthropicRateLimitException`, Ruby `RateLimitError`, PHP `RateLimitException`.
- **Server error (500 and above):** C# `Anthropic5xxException`, Ruby `InternalServerError`, PHP `InternalServerException`.
- **Network failure:** C# `AnthropicIOException`, Ruby `APIConnectionError`, PHP `APIConnectionException`.

For a final fallback clause, use a base class. C# has `AnthropicApiException`, Ruby has `APIStatusError` and `APIError`, and PHP has `APIStatusException` and `APIException`.

To treat 4xx errors as a group in C#, catch `Anthropic4xxException`, which all the 4xx classes also extend. Put any 4xx class that needs its own handling above it. A basic C# chain, without that grouping, is:

```csharp
try { /* Claude API call */ }
catch (AnthropicNotFoundException) { /* 404 */ }
catch (AnthropicRateLimitException) { /* 429 */ }
catch (AnthropicApiException) { /* other API errors */ }
```